A budget-minded engineering director notices that borderline ideas keep getting sent on for further searching. He asks why the first review does not simply reject the doubtful ones.

The `invention-intake` skill in Anthropic's ip-legal plugin (anthropics/claude-for-legal) weighs the two possible errors differently. It calls under-flagging an invention that should have been filed a "one-way door," a mistake that cannot be reversed. Its reasons are that the one-year US bar runs, foreign rights are lost at first public disclosure, and a competitor files first.

Over-flagging has a smaller cost in the skill's account, since it "just means a prior-art search that comes back empty." Given that difference, the instruction to Claude is "Stay on the two-way door side." For the director, this means doubtful inventions tend to be flagged for further review, and some of the resulting searches may turn up nothing.